**Should I switch on eager tool execution in the Claude tool runner? One of my tools places orders.**

Keep it off for that tool. The option is `run_tools_eagerly` in the Python SDK and `runToolsEagerly` in the TypeScript SDK, both part of the beta tool runner. When it's on, a tool call that is already complete can execute before the turn has stopped. The turn may afterwards end with `schema_enforcement_failed`, which models later than Claude 5.5 can return for output that doesn't match your schema, and by that point your order could already be placed. This is one of the exceptions to the runner's normal behavior of skipping a failed turn's calls, so tools with side effects shouldn't run with it enabled.